**How to turn closed business cases into an agent eval set**

These steps follow the recommendations in Anthropic's article "Don't let infrastructure slow down your agent build" (Alexander Bricken, December 14, 2026). Its running example is a hypothetical accounts payable agent that investigates invoice exceptions, meaning supplier invoices that don't match their purchase order or goods receipt.

1. **Find where the business already records its work.** In accounts payable, an exception arrives, a person investigates it, and the chosen resolution is saved in the same system. Each closed case therefore pairs an input with a human decision. A frozen copy captures both, so ground truth exists before the agent does, and a few handwritten tests can grow into a representative sample without a redesign. Lacking that copy, the operations team has to recreate it by hand.
2. **Limit the scope of the copy.** Large data volumes and personally identifiable information (PII) make this hard. Begin with only the tables the process reads and writes, and agree with data owners on how often to copy them and who can see them.
3. **Automate the replicas.** Often this means working with engineering teams to set up staging or UAT (user acceptance testing) environments that automatically produce time-stamped replicas of the backend data. On one engagement by Anthropic's forward deployed engineers, the eval data contained customer PII, and Anthropic agreed to work with it only inside the customer's network.
4. **Label and transform.** Convert the records into eval examples using the schemas defined beforehand, often with input and feedback from subject matter experts.
5. **Hide the answer.** When the agent runs on an example, conceal the case's resolution and anything recorded after it, so the agent cannot look it up.